`Invalid model parameter` is an error from Claude in Microsoft Foundry that concerns the value passed as the model. To resolve it, set `model` to your deployment name; in the C# and Go SDKs the field is `Model`. Then open the Foundry portal and check that the deployment exists and that its configuration is correct.